**Egress network policy in the Vercel self-hosted sandbox quickstart**

The network policy on each Vercel Sandbox in the Vercel self-hosted sandbox quickstart (anthropics/claude-quickstarts) governs egress, meaning outbound connections from the sandbox. It allows two destinations: the Anthropic API host and `registry.npmjs.org`. If the agent's tools need to reach other hosts, those hosts must be added where the webhook function creates the sandbox, in `Sandbox.create()`.